**Q: Our UI streams Claude's output live, and I hoped to animate the text of a browser `type` call letter by letter as it comes in. It shows up all at once. Is there a setting I missed?**

That's how streaming delivers it. For the Claude API's browser use tool (`browser_toolset_20260801`), each member call's `input` arrives as one complete `input_json_delta`, not as a series of fragments, so there are no partial pieces to animate. Having one whole `input` doesn't mean it's time to act, either. A turn can contain several calls, known as a batch action, so wait until the turn has finished. Then run the blocks in order and return one `tool_result` for each.